`check_bounding_boxes.py` performs the automated check that opens Step 3 of the non-fillable form workflow in the research-agent PDF skill (anthropics/claude-agent-sdk-demos). It verifies that none of the bounding boxes in `fields.json` intersect and that the entry bounding boxes, the areas where data goes, are tall enough. The script is run from the directory containing FORMS.md. If it reports errors, FORMS.md says to reanalyze the relevant fields, adjust the boxes and iterate until there are no remaining errors.

```
python scripts/check_bounding_boxes.py <JSON file>
```